`helm show values` is the first command in a Helm (Kubernetes) deployment of MCP Tunnels, the private beta feature that connects Claude to private MCP servers. It downloads the chart's default values file, which includes comments explaining each field. This command fetches version 0.1.0 of the chart's values from Anthropic's public registry and writes them to `values.yaml`:

```shell
helm show values \
oci://us-docker.pkg.dev/anthropic-public-registry/charts/mcp-tunnel \
--version 0.1.0 > values.yaml
```